Claude for commerce is an Anthropic offering aimed at retail, travel, telecom, and entertainment companies. According to its page on claude.com, Claude helps these companies build and deploy two kinds of AI agent: consumer agents, which serve customers, and merchant agents, which work internally on store operations. Anthropic says the agents sit in the company's own app, connect to the company's own systems, and can be deployed in weeks.